Accidentally leaving Claude Code at its most resource-hungry setting is something the tool guards against. While levels from low through xhigh chosen with `/effort` carry into the next session, the top level ends with the session in which it was chosen. A developer who wants it to last longer has to assign it to the `CLAUDE_CODE_EFFORT_LEVEL` environment variable. The level treated this way is max effort.